**Recovering an environment without losing sandboxes or volumes**

Sandboxes, volumes, and network policies all survive the recovery of a self-hosted Claude Managed Agents environment that was still on Agent Sandbox `v1alpha1` when GKE removed that version. Two costs come with it. Helm's record of past releases is wiped, and sessions have to wait for a sandbox until the procedure has finished. The procedure with these effects is the reinstall of the sandbox Helm chart, located at `kubernetes/chart` in the release archive.